A health insurance payer that wants prior authorization notification letters to follow its own format can supply custom templates. The templates go in a notification letter templates folder, which is searched automatically, and any matching file becomes the basis for the generated letter. This search happens in Subskill 2 (Decision & Notification) of the Prior Authorization Review skill, the Claude Code skill for payer organizations published in the anthropics/healthcare repository.